After months away from a side project, Gunnar opens the repository of a Model Context Protocol (MCP) extension that he once implemented. Its specification is no longer where the Experimental, Beta or Stable ones are kept, and he assumes that it was abandoned.

He should look in `specification/archived/`. Under SEP-3392 (Extension Lifecycle, created 2026-09-25), that directory in an `ext-<area>` repository holds two kinds of extension: those that have been promoted to Core, meaning into the core MCP specification, and those that have ended. The location alone does not tell Gunnar which happened. Promotion takes a Standards Track SEP, and a promoted extension then follows the rules of the core specification, with the Core Maintainers approving changes. Before deleting his code, Gunnar should check whether the extension ended or moved into the core specification.